**Which part of an AI governance plan deals with regulators and laws?**

In the AI governance framework described in Anthropic's Enterprise AI Transformation Guide, that is the job of compliance protocols. They ensure that an organization's AI use meets regulatory requirements across all relevant jurisdictions. The guide illustrates the range with GDPR in Europe at one end and industry-specific regulations in healthcare and financial services at the other, so both regional law and sector rules fall under this component. Compliance protocols are one of four critical components that the guide names, together with access controls, usage guidelines and quality standards.